Zoom web SDK video scales down automatically when its container is too small, so the container needs a minimum size to keep HD. One approach sets `style.minWidth` and `style.minHeight` to 1280×720 px by default, or 1920×1080 px when 1080 is the target, and fixes `style.aspectRatio` at `'16/9'`:

```javascript
container.style.minWidth = `${minWidth}px`;
container.style.minHeight = `${minHeight}px`;
container.style.aspectRatio = '16/9';
```

Those lines form the end of `ensureHDContainer(container, targetResolution = 720)`, the sizing helper in the HD video resolution guide of the partner-built Zoom plugin for Claude.